**`deniedPluginMcpServers` matches addresses (Claude Desktop on 3P)**

`deniedPluginMcpServers`, the managed-configuration key (since version 2.16120.0) that blocks remote MCP servers for plugins in Claude Desktop on 3P (third-party deployments), compares each entry with an address, not with a server. The same server reached under another host name or IP is not matched, and neither is one reached behind a plugin's local server. An administrator who wants plugin servers kept out at any address sets the allow list `allowedPluginMcpServers`.